**Why continuing a thread won't collect the credit**

After a refusal, sending a continue request on the existing thread can't redeem Claude's fallback credit (beta). What works is a request that opens a new thread or has none, containing the whole conversation plus the `system` prompt and `tools` that were in effect. There is only one attempt to spend, and it can disappear silently if the call fails, as with a timeout. These rules apply to single-use tokens issued for message threads.